A product lead at a software startup is comparing AI models and wants to read how another company reached its decision. Anthropic's case study on Panorama, a K-12 education company, reports that Panorama chose Claude on two grounds: performance quality and the security capabilities needed for handling sensitive student information. John Kennedy, formerly founder and CEO of Mesa (acquired by Panorama in 2023), puts it this way: "Claude outperformed alternatives in our internal evaluations while meeting our strict security requirements." The comparison was Panorama's own internal testing, reported by Kennedy. The case study does not name the alternatives or the Claude model version that was evaluated. Panorama runs Claude in Amazon Bedrock.